**Q: Half of what I keep in Evernote is photos of whiteboards and recordings of meetings. I've heard Claude's Evernote plugin can search inside those too. Is that true?**

That is correct, going by the plugin's listing in the Claude marketplace. Search through the Evernote MCP server, which links an Evernote account to AI tools, reaches text inside scanned documents, photos and images, and also inside transcribed audio and video. The listing calls this feature "Find what you never typed" and names handwritten pages, whiteboard shots, receipts and recorded meetings as things that are searchable alongside your written notes. For audio and video, the text being searched is the transcription.